Updating the agent configuration is one of two ways to redeclare wrapped MCP tools in Claude Managed Agents (beta): it applies to an idle session, and the other way is to declare the tools again on the agent. Wrapped tools are MCP server tools declared as custom tools and served by a self-hosted sandbox worker. Whenever the server's tools change, redeclare them by either route first, then restart the worker.